An invalid beta name in the `anthropic-beta` header causes the Claude API to answer with a `400` error response whose error type is `invalid_request_error`. The header exists to enable experimental features by name, and a value that isn't a valid name is rejected. This header triggers the error:

```http
anthropic-beta: invalid-beta-name
```

The same `400` response also appears when the beta is one that your organization doesn't have access to. Checking the value against the exact name documented for the feature is the fix for the invalid-name case.